**Q: Same bug failing dozens of tests in a ported codebase. Patch every spot?**

Anthropic's July 2026 guide to large-scale code migrations with Claude Code says to move the fix upstream instead. In its process, agents translate code by following a rulebook of migration rules. When the same failure repeats across many tests during the behavior-matching step, you amend the rule that produced the bug, then regenerate only the files that rule touched. This follows what Anthropic calls the core insight of these projects: "you don't fix the code. You fix the process (loop) that produced the code."